**Carried-over system prompts and skills on Claude Fable 5.2**

System prompts, skills and other instructions written for earlier models need a review when they move to Claude Fable 5.2. That review is one of the closing checks in a migration from Claude Opus 5. The others are measurements. Re-run your effort sweep, a comparison across effort levels, on your own evals. Then establish new baselines for cost and latency. Claude Fable 5.2 supports all five effort levels, and its default is `high`.